A platform engineer is writing one shared parser for Claude API spend limit data and plans to refresh a cached cap only when its `updated_at` timestamp moves. That shortcut fails for one of the two beta spend limit scopes that describe Claude Console organizations. The `workspace` scope selects a single workspace of such an organization by `workspace_id`. The `usage_tier` scope is the monthly spend cap that Anthropic sets for the organization from its usage tier, or a higher cap that Anthropic granted. It is read-only, and both its `created_at` and `updated_at` hold the organization's creation time, so `amount` can change with no change to `updated_at`; the parser has to compare `amount` itself. Both types appear in the scope schema of List Effective Spend Limits, although that endpoint supports Claude Enterprise organizations only.